**Context needed for a budget scenario comparison in Claude**

A side-by-side budget scenario comparison in Claude chat needs no uploaded file. The numbers that the user types into the prompt are the context. One total figure and a percentage split across the main categories is enough, for example about $2.1M divided roughly into 60% programs, 25% ops and 15% fundraising. Rough figures are fine, because what Claude draws is a comparison of shapes rather than a budget.